**Every mode is rejected for one Slack channel**

A well-formed `{"type": "mention_only"}` returns `400` for a particular channel, and `{"type": "automatic"}` does as well. One explanation in the Claude Tag API (beta, Claude Enterprise only) is that the channel belongs to the set that can't store any mode, which can include a channel stored under an Enterprise Grid's ID. People there pick Claude's mode in Slack, and the channel keeps their choice. The API refuses each non-`null` `reply_mode` sent to it.